The review-gates step of `build-guide`, a skill in the legal-clinic plugin (anthropics/claude-for-legal), decides which student work a supervising attorney must check. Claude is told to ask: "Which work product needs your review before it goes to a client? Which can students send directly? Default: everything client-facing needs review." The options are presented as a table, listing each kind of work product beside its gate, which the supervisor fills in.